The Cost Optimization page from Anthropic is where per-model figures should come from when sizing cost levers for a Claude API workload. A freshly fetched copy is combined with the workload's own spend components, measured or estimated, to get each lever's savings ceiling. If the page can't be fetched, the ceiling is carried as a relative bucket (largest, medium or small) instead of a specific number.